**I need to clean out a pile of old rows. Since the Zite plugin for Claude has bulk operations, it must have a bulk delete too, right?**

It doesn't list one. The Zite plugin for Claude names two bulk tools, `bulk_create_records` and `bulk_update_records`, and neither deletes anything. Its tool list has no bulk delete tool. The only tool named for removing records is `delete_record`, which sits with the other single-record write tools, `create_record` and `update_record`. That makes five record-writing tools in total: create and update each come in a single-record and a bulk form, while delete appears only in the single-record form.